The `/kb-article` skill in Anthropic's customer-support plugin presents its output under the heading "KB Article Draft". Five fields come first: Title, Type, Category, Tags, and Audience. The full article follows them. A closing "Publishing Notes" block lists where the content came from (Source), any existing articles to update, the SME (subject matter expert) or team whose review is needed if technical accuracy needs verification, and a suggested review date.